Applying one change to every tool in a list is tempting in Python, as in `[{**tool, "strict": True} for tool in tools]`. Check what the list holds before doing that on Claude Sonnet 5.6. If it includes the browser use, computer use or MCP toolset, those entries can't take the strict tool use setting. Among the remaining tools, only the ones that require it should be marked `strict: true`.